**Getting the breakout room helpers on Android**

Work with Zoom breakout rooms on Android is divided between two helper objects, one that creates rooms and one that manages them. A Kotlin app obtains the first with `getCreatorHelper()` and the second with `getAdminHelper()`. Per the Zoom plugin's breakout rooms reference for the Android Meeting SDK, both methods are called on the breakout room controller, which comes from `ZoomSDK.getInstance().meetingService?.inMeetingBreakoutRoomController`.

```kotlin
val boController = meetingService?.inMeetingBreakoutRoomController

// Get creator (for creating rooms)
val creator = boController?.getCreatorHelper()

// Get admin (for managing rooms)
val admin = boController?.getAdminHelper()
```